**Q: Host changes, manager changes, renames: what are the signatures in the Zoom plugin's Linux `BotDelegate`?**

The Linux Video SDK session-join example in the Zoom plugin (anthropics/knowledge-work-plugins) declares three overrides under the comment "Host/manager events". `BotDelegate` is the example's subclass of `IZoomVideoSDKDelegate`, the Zoom Video SDK callback interface.

```cpp
virtual void onUserHostChanged(IZoomVideoSDKUserHelper* pUserHelper,
                              IZoomVideoSDKUser* pUser) override;
virtual void onUserManagerChanged(IZoomVideoSDKUser* pUser) override;
virtual void onUserNameChanged(IZoomVideoSDKUser* pUser) override;
```

Only `onUserHostChanged` takes two arguments, an `IZoomVideoSDKUserHelper*` followed by an `IZoomVideoSDKUser*`. Both `onUserManagerChanged` and `onUserNameChanged` take just the `IZoomVideoSDKUser*`. All three pass a single user, unlike `onUserJoin` and `onUserLeave`, which pass a list of users as `IVideoSDKVector<IZoomVideoSDKUser*>*`.